**`caller` on tool use blocks (Claude beta Messages API)**

`caller` is an optional field of type `BetaToolUseCaller` on tool use blocks in the Claude beta Messages API. One block that has it is `BetaComputerCursorPositionToolUseBlock`, which represents a call to the computer toolset's `cursor_position` tool. The field says which party invoked the tool call: the model directly, or a server tool on its behalf.

```
caller: optional BetaToolUseCaller
```